**How many sources of memory one session can use**

An agent sometimes needs several bodies of saved knowledge at once, for instance a customer's preferences that it may edit and brand guidance that it should only consult. Claude Managed Agents supports this in its public beta by letting several memory stores, which are file directories that persist across sessions, be attached together. The ceiling is eight stores for a single session. Every attached store has an access level of its own, either `read_write` or `read_only`.